**Q: My understanding is that in Zoom co-browsing the agent sees only the date a customer finally picks, not the whole date picker interaction. Correct?**

Correct. Date pickers are one of three controls that the Zoom Cobrowse SDK synchronizes only partially, meaning that just the selected result is mirrored. The `zoom-cobrowse-sdk` skill in the partner-built Zoom plugin for Claude lists drop-down boxes, date pickers and color pickers under this known limitation, with the same rule for each. When a customer chooses an option from a drop-down box, picks a date or picks a color, the chosen value is what gets synchronized to the agent viewing the page.